Camila teaches a programming course and handed out Claude Code setup notes containing a full versioned model ID. A term later, students report "There's an issue with the selected model", which means the name was not recognized or their account lacks access to it.

For students on the Anthropic API, she rewrites the notes to use an alias, a short name such as `sonnet` or `opus`, instead of the full versioned ID:

```bash
claude --model sonnet -p "Explain this function"
```

She adds a caveat to the notes: an alias resolves to a default model that can change over time, so the model behind `sonnet` may differ from one term to the next.

A few students reach Claude through a third-party provider at their employers. The advice for them differs: on a third-party provider, pin a current model version.